**Our linter wants camelCase everywhere, and my TypeScript driver for Claude's browser toolset mixes styles. Did I copy something wrong?**

Probably not, because the mix is how the Anthropic TypeScript SDK's browser toolset (beta) names things. Wire-style names keep snake_case: `tab_id` on inputs and tab entries, `state_changes` in the state report, and the `left_click` member. Options and helper fields are camelCase: `urlPolicy`, `browserState`, the tool runner's `runToolsEagerly`, and `mediaType` on a screenshot result.

One line in Anthropic's example `screenshot` member shows both conventions:

```typescript
return { data: await this.backend.pngBase64(input.tab_id), mediaType: "image/png" };
```

`input.tab_id` is the snake_case input field, `mediaType` is the camelCase result field, and `pngBase64` is a method on your own `backend` wrapper. Leave the SDK's names as they are spelled and exempt them from the lint rule.